An office manager at an accounting practice opens her organization's settings and finds that "Let Claude work across apps" is now off, although she remembers it being on. To learn when it changed, she asks a colleague to query the Claude Compliance API. The activity feed at `GET /v1/compliance/activities` records this event as `org_work_across_apps_disabled`, returned as an `OrgWorkAcrossAppsDisabled` object, which means the organization's "Let Claude work across apps" setting was turned off. The entry has an `actor` and may include `created_at`, `previous_value` and `current_value`. Its counterpart, `org_work_across_apps_enabled`, records the setting being turned on, so passing both types in `activity_types[]` shows the changes in each direction.